**Status check: is worker monitoring GA, where does it run, and is it ZDR?**

*Evaluating self-hosted Claude Managed Agents and want the basics in one place.*

It is beta, not generally available. Reading queue stats and stopping sessions fall under the beta header `managed-agents-2026-04-01`. Three platforms offer it, each in beta: Claude Platform on AWS, the Claude API, and Claude Models on Google Cloud (Anthropic managed), where you write your own worker that calls the Environments Work endpoints.

Managed Agents is not eligible for zero data retention (ZDR), with one exception: self-hosted Managed Agents under Legacy ZDR. Sessions are stateful resources, so a transcript stays until you delete it.